**Code review: is catching `400` enough for encryption key outages?**

*A teammate's Plugins API wrapper for Claude Enterprise checks for status `400` plus `cmek_key_disabled` or `cmek_key_network_blocked`, and nothing else. Approve?*

Ask for a `503` branch first. While the customer-managed encryption key is unavailable, each request that the outage affects can return `503` too. That covers archive downloads, plugin and version creates, served-version changes, and library-marketplace deletes. It also covers reads and lists, which normally succeed with five encrypted fields set to `null` and so are easy to overlook in error handling. The existing `400` check is correct and should stay. While you are in there, add a fallback: new error codes might be added, and a code the wrapper does not recognize should be treated the way its status is treated.